`s3:x-amz-server-side-encryption` and `s3:x-amz-server-side-encryption-aws-kms-key-id` are conditions on every `s3:PutObject` grant held by the transcripts and review roles of a customer-held Amazon S3 bucket under Enterprise Frontier Safeguards (EFS) on Claude Platform. The first must be `aws:kms`. The second must be the full ARN of `RetentionKey`, the CloudFormation stack's KMS key. Transcripts, setup probes, review cases, summaries and notices are therefore all encrypted under that key.

```yaml
s3:x-amz-server-side-encryption: aws:kms
s3:x-amz-server-side-encryption-aws-kms-key-id: {"Fn::GetAtt": [RetentionKey, Arn]}
```